`runner-scaffold.mjs` in the Claude API skill is shaped for hillclimbing from the start, meaning for later rounds that add variants such as `v1` and `v2` next to the `baseline` of a Claude app eval. It offers the flags `--variant`, `--model`, `--reps` and `--timeout-s`, writes rep-aware filenames with resume, handles frozen pairwise references, and treats `_state.json` as read-only. With those pieces already in place, running `v2` later costs one flag rather than a refactor.